**Q: `slack_channel` under `sources` in the Claude Tag workspace Terraform data source: what's inside?**

One read-only string. In the Anthropic Terraform provider's `anthropic_beta_claude_tag_slack_workspace` data source, `sources` records the settings level that each setting's value comes from, and `slack_channel` is one of those levels. Under both `sources.guest_policy` and `sources.instructions`, the `slack_channel` level holds only `slack_channel_id`, the channel's identifier, which starts with `slch_`.

That value has a different form from Slack's own channel identifier. Slack's identifier starts with `C` or `G`, such as `C0456EFGH`, and appears as `channel_id` inside the `slack` block of the separate `slack_grid_channel` level.